Magic numbers are configuration values that appear in code without any explanation. In scripts bundled with an Agent Skill on Claude Platform they should be avoided, and they are also known as "voodoo constants" (Ousterhout's law). A Python example:

```python
TIMEOUT = 47  # Why 47?
RETRIES = 5  # Why 5?
```

Configuration parameters should be justified and documented instead. If the author does not know the right value, it is unclear how Claude would determine it.